AWS configuration for the STS path of Claude Workload Identity Federation (WIF) has three steps. First, outbound web identity federation is enabled for the AWS account. Second, the IAM role that the workload runs as is granted the `sts:GetWebIdentityToken` permission. Third, the account's STS issuer URL is looked up so that it can be registered with Anthropic as the federation issuer.